**Q: To grab a file attached to a Confluence page, the `/download/attachments/...` link is the recommended route, isn't it?**

It isn't. The Confluence Cloud REST API reference in the confluence-api skill of Anthropic's claude-tag-plugins repository says those ad-hoc `/download/attachments/...` URLs are deprecated, and it prefers the v1 download endpoint, `GET /rest/api/content/{id}/child/attachment/{attId}/download`. That endpoint delivers the attachment's raw bytes by way of a 302 redirect, so curl needs `-L` to follow it:

```
curl -L -u "email:api_token" \
  "${CONFLUENCE_BASE}/rest/api/content/{id}/child/attachment/{attId}/download"
```

`${CONFLUENCE_BASE}` is your site's `/wiki` root, such as `https://your-domain.atlassian.net/wiki`, and curl's `-u` handles the Basic authorization header.